Declaring `computer_toolset_20260801`, the toolset for computer use with Claude, adds about 4,500 input tokens to a request when its default members are kept. The count is about 4,590 on Claude Sonnet 5 and about 4,520 on the other supported models. It includes both the definitions of the member tools and the tool use system prompt. Turning off the `zoom` member through `configs` lowers it by about 410 tokens. In other respects, computer use follows standard tool use pricing.